Firmware for a line of smart thermostats only compiles on machines where the vendor toolchain is installed, so the embedded team wants an agent's commands to execute on those machines. One engineer has begun sketching a home-made loop that fetches jobs and runs tools.

Claude Managed Agents already ships that component. A `self_hosted` environment is served by prebuilt workers, which are processes on your own host that claim sessions from the environment's queue and run the tools there. They come as the `ant` CLI worker and as SDK helpers. With the CLI, the loop is a single command:

```bash
ant beta:worker poll \
  --environment-id "$ANTHROPIC_ENVIRONMENT_ID" \
  --environment-key "$ANTHROPIC_ENVIRONMENT_KEY"
```

The feature is in beta on two platforms, the Claude API and Claude Platform on AWS. Its beta header is `managed-agents-2026-04-01`.